**Slack AI-Powered Search**

AI-Powered Search is a Slack feature enhanced by Claude models. Slack users ask questions in natural language, and the feature searches for relevant information across all content, including conversations, threads, and files. Anthropic's case study on Slack says that the search results locate relevant content and are clear and rapid. It is one of several Slack AI features that the study describes.